Regular expressions have piled up in the backend of an online-course platform. Its agent on the Claude API enrolls students by running shell commands, and the developer parses each command string to work out who was enrolled in what. The patterns break whenever the command is worded differently.

The fix is to promote enrollment from bash to a dedicated tool, meaning a tool defined for that one action. A dedicated tool gives the harness, the application code that handles Claude's tool calls, an action-specific hook with typed arguments, here a student and a course. With that hook the harness can intercept the call before it runs, gate it behind an instructor's approval, render it as an enrollment card in the admin screen, or audit it as a clean record. Bash supplies only an opaque string with one shape for every action, so the parsing code was rebuilding structure that typed arguments provide directly.